A dog groomer is pleased to hear that her appointment app is listed on an automation service, and she expects setup to begin. She needs to look up one client's upcoming visits, though, and the listing has no action that does it. The build-connector skill in Anthropic's Small Business plugin does not count this as success. When its discovery process searches Zapier, Claude checks for the specific trigger or action the use case needs, not just whether the app itself is on Zapier. An app that is on Zapier but lacks the one action the scope needs is not a match. The skill tells Claude to say so plainly and continue to the next discovery section, which is the search for a documented API from the vendor.